**What the isolation in `claude plugin eval` covers**

`claude plugin eval` (Claude Code v2.1.269 or later) isolates each run of a plugin's test cases. That isolation restricts what the agent under test, the Claude session answering a case's prompt, is able to reach. It does not form a boundary against the plugin's own code. A suite in which every case passes therefore tells you nothing about whether the plugin is safe.